**Honest beginner question: does `Invalid model parameter` from Claude in Microsoft Foundry mean the Claude model I picked was retired?**

The fix for that message concerns your deployment name, so look there. Set the `model` parameter to the name of your Foundry deployment. In the C# and Go SDKs, the same parameter is written `Model`. A deployment's name defaults to the model ID, for example `claude-opus-5-6` for Claude Opus 5.6, but it can be a custom name chosen in the portal.

Next, open the Foundry portal and verify two things: that a deployment with exactly that name exists, and that it is configured correctly.